**Pre-launch checklist: can this integration turn on message threads?**

Before adding message threads to a Claude Messages API integration, confirm the four items below. A message thread holds a conversation on the server for a short time. The full conversation, system prompt and tools go up once. Later requests carry only the new messages and the `id` of the previous response, and the API rebuilds the conversation before it calls the model. What comes back is the usual message.

1. **Platform.** The feature is in beta on the Claude API, Claude Platform on AWS, Claude Models on Google Cloud (Anthropic managed) and Microsoft Foundry.

2. **Request changes.** The request needs the `thread` parameter and the beta header `message-threads-2026-08-12`.

3. **Model.** The `model` value must be one of these:
   - Fable: `claude-fable-5-2`, `claude-fable-5-1`, `claude-fable-5`
   - Mythos: `claude-mythos-5-2`, `claude-mythos-5-1`, `claude-mythos-5`, `claude-mythos-preview`
   - Opus: `claude-opus-5-6`, `claude-opus-5-5`, `claude-opus-5`, `claude-opus-4-8`, `claude-opus-4-7`, `claude-opus-4-6`, `claude-opus-4-5-20251101`
   - Sonnet: `claude-sonnet-5-6`, `claude-sonnet-5-5`, `claude-sonnet-5`, `claude-sonnet-4-6`
   - Haiku: `claude-haiku-5-5`, `claude-haiku-4-5-20251001`

4. **Data retention.** Message threads are not eligible for zero data retention (ZDR). The conversation, system prompt and tools of a thread are held in memory and encrypted under a server-managed key. They are never written to durable storage, and they are deleted no more than 1 hour after the thread's last use. Turning threads on does not affect your use of other features that are ZDR eligible.